**Q: I've always treated a 403 as a single case in my code. For the Claude API call that updates an organization's API key, is one generic branch enough?**

A single branch would hide a distinction that the API gives you. The beta Update API Key endpoint, `POST /v1/organizations/api_keys/{api_key_id}`, can fail with HTTP status 403 and either of two endpoint-specific error codes: `api_key_requester_unconfirmed` or `sandbox_egress_restricted`. The code is the value of `error.details.error_code` in the response body, so log that field or branch on it. The endpoint's other specific codes, `org_api_key_limit_exceeded` and `workspace_api_key_limit_exceeded`, use status 400 instead. A default branch is still needed, as the Claude API's general HTTP errors can be returned too.